Rotating passwords for machine clients is a quarterly chore at a courier-tracking company. When an agent joins the list of clients of the OAuth service, the operations lead opens a ticket to generate one more secret and schedule its rotation.

That ticket can be closed. With workload authorization grants, where a self-hosted Claude Managed Agents server asks an OAuth authorization server for an agent's access token, no client secret exists. The agent identity signing key authenticates the client.

What the company may need is a client ID. If its authorization server requires a registered client, the matching entry in the file-only list `agent_identity.wag.authorization_servers` sets `client_id` beside the required `issuer` and `urls` fields. If no registration is required, `client_id` stays unset, and it has no default. The signing key itself comes from the agent identity settings, which grants depend on.